**Order of steps around `user.interrupt`**

`user.interrupt` brings a `running` Claude Managed Agents session (beta) to a state where its agent configuration can be updated. Three steps follow in order. Send the `user.interrupt` event alone, with no other events beside it. Wait until the session's status reads `idle`. Only then send the update to `tools` or `mcp_servers`. The event has a limit: it does not end a workflow run. If a run is open, running or paused, the update fails with a 400 error even after the interrupt.